**Offline access** is a setting on an app's **Permissions** tab that has to be turned on before the app uses the `offline_access` scope in signing in with Claude (beta). That scope provides a refresh token representing the other scopes in the request. It is not among the scopes enabled from the start: an app created for sign-in begins with `openid`, `email` and `profile` turned on.